Hannah leads a small merchandising team and has just hired a junior analyst whose Bloomreach user has narrow rights. The analyst asks to connect Claude to Bloomreach. Hannah wonders whether an assistant in the middle could let him view or edit things that his own login keeps out of reach.

With Loomi Connect, the Claude marketplace plugin for Bloomreach Marketing and Search accounts, it can't. Access follows the user's existing Bloomreach IAM (identity and access management) permissions. In the listing's words, "Claude can only see and change what your user is already allowed to do."

The limit applies to reading and to writing alike. When the analyst signs in with Bloomreach SSO, Claude's reach matches the reach of his user. Something he isn't permitted to view stays hidden from Claude, and something he isn't permitted to edit can't be changed by Claude through his connection.